**One thread in my workflow run sits on a custom tool call for ages while the others keep working. What signal should trigger my client's response?**

Trigger on the tool-use event itself. In Claude Managed Agents (beta), as long as other threads of a dynamic workflow run are working, the session stays `running` and sends no `session.status_idle`. A client that holds its answers until an idle with `requires_action` leaves that thread waiting. Handle these event types the moment they arrive on the primary thread's stream (the session-level event stream):

```
agent.tool_use
agent.mcp_tool_use
agent.custom_tool_use
```

For a custom tool, that means acting on `agent.custom_tool_use` directly, even though the session still reports `running`.